Running macOS 14 or later and Claude Code v2.1.336 or later isn't enough for a Team or Enterprise member to see `computer-use` under `/mcp` in the Claude Code CLI. This built-in MCP server gives Claude screen and app control, and on those plans it's a public beta that must first be switched on for the organization. The role that has to do this is the Owner.